**Q: Our collector needs a login. I figured I'd embed the user name and password in the URL for Claude for Outlook's telemetry setting, like we do for some other tools. Fine?**

That address will be refused. The Claude for M365 add-in (Claude for Excel, PowerPoint, Word, and Outlook) rejects any `otlp_endpoint` value that contains a user name or password. After loading a refused address, it sends no traces or logs until a corrected address takes effect, and the task pane shows no message.

Keep `otlp_endpoint` as the plain base URL of your OpenTelemetry collector and send credentials in `otlp_headers`, which takes `key1=value1,key2=value2` pairs. In a direct-provider deployment's bootstrap endpoint response, it looks like this:

```json
{
  "otlp_endpoint": "https://otel-collector.example.com",
  "otlp_headers": "Authorization=Bearer <token>"
}
```